Suppose a research agent built with Claude Managed Agents (beta) is moving from the Claude API to Amazon Bedrock. The built-in `web_search` tool that it used to find information will not be there, and neither will `web_fetch`. For searching the web, the agent has another option on Amazon Bedrock: going through Amazon Bedrock AgentCore Gateway to use AWS's Web Search Tool.